A proposal about agent loops or coordination among sub-agents in the Model Context Protocol (MCP) community is a matter for the Agents IG. One about task management fits the Tasks and Events WG. Only where the subject is the interactive UI surface itself, or the points at which that UI integrates, does it fall to the MCP Apps Working Group, which excludes general agent orchestration from its scope.